One check and one replacement prepared Claude Fable 5.1 code for the models released on November 9, 2026. Developers were told to swap the earlier `computer_20251124` tool for the computer use toolset, because Amazon Bedrock was the only platform where that tool did not produce a 400 error. They were also told to look, ahead of switching, for any place where their code changes earlier messages, `tools`, or `system`, on account of the prefix check. Both steps applied to Claude Fable 5.2 (`claude-fable-5-2`) and Claude Mythos 5.2 (`claude-mythos-5-2`).